Dropping the spend cap from a Claude Managed Agents session cannot be undone, because a removed budget can never be re-added to that session. If the goal is only more room to spend, changing the cap to a higher amount keeps a limit in place. For full removal under the `managed-agents-2026-04-01` beta, call `POST /v1/sessions/$SESSION_ID` and set the `budget` field to `null`.

```json
{ "budget": null }
```